`claude mcp add` prints two lines in the terminal after it saves an MCP server for Claude Code. The first begins with `Added`, and the second begins with `File modified:` followed by the full path of the file that was written. `Added` confirms only that the start command was saved; Claude Code has not run it. If the path in the command is wrong, nothing here flags it, and the problem would appear only mid-session, when Claude doesn't have the tools. A first line for a user-scope server reads:

```plaintext
Added stdio MCP server rooms with command: uvx --from mcp[cli]==2.4.0 mcp run /path/to/server.py to user config
```